`aws:amz:us-east-1:bedrock-mantle` is the value given to cURL's `--aws-sigv4` option to sign a request for Claude in Amazon Bedrock in `us-east-1`. The access key pair goes in `-u`, the session token goes in `x-amz-security-token`, and `anthropic-version` is `2026-10-21`. The JSON body carries `model`, `max_tokens`, and `messages`.

```bash
curl https://bedrock-mantle.us-east-1.api.aws/anthropic/v1/messages \
  --aws-sigv4 "aws:amz:us-east-1:bedrock-mantle" \
  -u "$AWS_ACCESS_KEY_ID:$AWS_SECRET_ACCESS_KEY" \
  -H "x-amz-security-token: $AWS_SESSION_TOKEN" \
  -H "content-type: application/json" \
  -H "anthropic-version: 2026-10-21" \
  -d '{
    "model": "anthropic.claude-opus-5-5",
    "max_tokens": 1024,
    "messages": [
      {"role": "user", "content": "Name three rivers in Europe."}
    ]
  }'
```